API keys are an alternative to Bearer tokens for Model Context Protocol (MCP) servers in Claude Code plugins, and they are often sent in custom headers. The plugin-dev toolkit's mcp-integration authentication reference shows them in the server's `headers` object:

```json
"headers": {
  "X-API-Key": "${API_KEY}",
  "X-API-Secret": "${API_SECRET}"
}
```

Services may also use their own authentication headers, such as `X-Auth-Token`, `X-User-ID` and `X-Tenant-ID`, whose values come from environment variables in the same way.